A QA engineer, Ravi, finds that a colleague's Claude Code plugin command cannot locate its helper scripts. He needs to learn whether the path to the plugin is resolving at all, and whether the expected files are present.

The plugin-dev plugin's command-development skill (anthropics/claude-plugins-official) suggests adding debug lines to the command using bash execution, an exclamation mark followed by a backticked shell command. To verify that the `${CLAUDE_PLUGIN_ROOT}` environment variable expands, Ravi adds:

```bash
!`echo "Plugin root: ${CLAUDE_PLUGIN_ROOT}"`
```

To check that the plugin's resources exist, he lists the folders that hold them:

```bash
!`ls -la ${CLAUDE_PLUGIN_ROOT}/scripts/`
!`ls -la ${CLAUDE_PLUGIN_ROOT}/config/`
```

The first line prints the path the command is actually using. The other two show the contents of the scripts and config folders, so Ravi can see whether a missing file explains the failure.